**Giving teammates a skill with nothing to install**

A developer who wants every teammate to have the same Claude Code skill, without asking anyone to install anything, can let Git do the distribution. Cloning the repository delivers the skill, and pulling brings in whatever changes have been pushed since. To get this behavior, put the skill in the repository's `.claude/skills` directory and commit it. Among the ways of sharing Claude Code skills, this one is the simplest.